**Q: Managed Agents: what's the exact condition for "this turn was refused"?**

In Claude Managed Agents, a turn was refused when `stop_reason.type` or `stop_details.type` equals `refusal`. It's an OR: a match on one field is enough. Apply the test when the `session.status_idle` event arrives, since that event reports refusals.

This Python function takes the event as a parsed JSON dictionary:

```python
def turn_was_refused(event: dict) -> bool:
    stop_reason = event.get("stop_reason") or {}
    stop_details = event.get("stop_details") or {}
    return (
        stop_reason.get("type") == "refusal"
        or stop_details.get("type") == "refusal"
    )
```

The `or {}` guard on `stop_details` is needed because that field is `null` for any turn that wasn't refused, and Python parses `null` as `None`.